**Keeping DMs for connected members while stopping organization-billed ones**

One Claude Tag control leaves one-to-one DMs working for Slack members with a connected Claude account and ends the DMs that unconnected members send on the organization's bill, at the cost of silencing Claude in all channels that follow it. Open the **Channels** tab under **Claude's access**, pick the workspace's page, and look at the top of the **General** tab for **Enable Claude Tag in this workspace**. When the workspace follows the **Slack** page, turn off **Respond in all channels** (or **Respond in channels**) in the same spot on that page.